# Decision Guide: When k12-lesson-differentiation Is the Right Skill

Claude for Teachers includes four agent skills, published in Anthropic's anthropics/k12-teacher-skills repository. These questions settle whether a request belongs to `k12-lesson-differentiation`, the one that reworks a math, ELA, science or social studies lesson for K-12 students below, at and above grade-level proficiency.

**Does a lesson already exist?** The skill adapts only a lesson that the teacher brings or names. It does not create one from scratch.

**Is the teacher asking for a new lesson that comes with leveled materials?** That request goes to `k12-lesson-plan-creation`, which handles it as one package. Asking for differentiation as part of a new lesson does not move the job to the differentiation skill.

**Is the request about grading, rubrics, assessment feedback or quizzes?** All four are outside what `k12-lesson-differentiation` is for.

**Is there a signal that tiers are wanted?** An explicit ask to differentiate, tier or scaffold a lesson triggers the skill. An implicit signal does too, such as a teacher saying "my students are at different levels".

**Are details about the lesson or the students missing?** The skill's description says to load it before asking the teacher any clarifying question about the lesson, the tiers or student levels. Loading comes first, and questions follow.

**Is the Learning Commons Knowledge Graph connector absent?** That is no obstacle. The connector gives Claude access to academic standards across all 50 states, and the skill uses it when it is connected, but the skill is fully functional without it.